Forgotten hosts, exposed management interfaces, default credentials and misconfigured storage are weaknesses that a scan of source code does not see. Anthropic says in "Preparing your security program for AI-accelerated offense" that an AI offensive agent attacking the perimeter from the outside, holding no credentials and no source access, can catch them. The recommended schedule matches the one used to refresh the inventory of internet-facing systems. The post calls this technique autonomous external red-teaming.